An unlinked workspace, meaning one that isn't linked to a given customer under Enterprise Frontier Safeguards (EFS) on Claude Platform, still accepts that customer's requests. It handles their data with its own key, its own bucket, and its own retention settings. For a customer who holds their own bucket, requests should go through their linked workspace with their user profile ID on each one.